"Nothing has touched our prompts" is the caption a developer drafts for a status panel on a farm equipment maintenance bot. The panel pulls Anthropic's staff-access events and has shown zero results so far.

The caption claims too much. Those events come from Access Transparency, which logs human views of an organization's covered content to the Compliance API Activity Feed. An empty feed means that no human at Anthropic has viewed the covered content. It does not mean that the content went unprocessed by automated systems: Anthropic's safety systems and classifiers run in normal operation and generate no `anthropic_access` events.

A more accurate caption is "No human views by Anthropic recorded." The panel should also note that events can take up to 2 business days to arrive after an access.